# Code review: an MCP client's retry logic for Multi Round-Trip Requests

The change under review, in plain JavaScript, handles a Model Context Protocol (MCP) 2026-07-28 response with `"resultType": "input_required"`. Under Multi Round-Trip Requests (MRTR), that response asks the client to gather input and retry its original request.

```javascript
const result = response.result;
const state = JSON.parse(result.requestState);
const inputResponses = [usernameAnswer, samplingAnswer];
const retry = { jsonrpc: "2.0", id: response.id };
```

**Parsing `requestState`.** Remove this line. `requestState` is an opaque string that has meaning for the server alone. A client MUST NOT inspect it, parse it, modify it or assume anything about what it contains. The field is also optional, so it may be absent. When it is present, the client echoes it back on the retry.

**An array of answers.** `InputResponses` is a map and not a list. Each key must correspond to a key that the server used in `inputRequests`, and each value is the client's result for that request, for instance an `ElicitResult`, `CreateMessageResult` or `ListRootsResult`:

```javascript
const inputResponses = {
  github_login: usernameAnswer,
  capital_of_france: samplingAnswer,
};
```

**Reusing `response.id`.** The retry is a new request, not a continuation of the first. The specification's example uses id 1 for the initial call and id 2 for the retry, and the final result is returned on id 2. Build the retry with the original request params plus the input that was requested.

**Missing `_meta`.** Nothing here adds request metadata to the retry. All requests MUST carry the required `_meta` fields, retries included. That metadata has keys such as `io.modelcontextprotocol/clientInfo`, `io.modelcontextprotocol/clientCapabilities` and `io.modelcontextprotocol/protocolVersion`.